**Q: How far does the confidentiality boilerplate in the clinical-trial-protocol skill's template reach, and who can still inspect records?**

A: The example text in Section 10.1.3 of FDA-Clinical-Protocol-Template.md, in Anthropic's anthropics/healthcare repository, requires customization. As written, it extends confidentiality to testing of biological samples and genetic tests, in addition to participants' clinical information. No information about the study or the data is released to any unauthorized third party without the sponsor's prior written approval. Inspection is allowed for the study monitor, other authorized representatives of the sponsor, and representatives of the Institutional Review Board (IRB), regulatory agencies or the pharmaceutical company supplying study product. They may inspect all documents and records the investigator is required to maintain, including participants' medical records and pharmacy records.